Why would agent commands still be sharing a node's kernel after a cluster has adopted gVisor or Kata? In self-hosted Claude Managed Agents on Kubernetes, the change of runtime does not reach earlier sessions, which remain on `runc`, the standard container runtime. An operator who wants them gone should first save any files worth keeping, because the ending operation removes each session's `/workspace` volume. That operation is archiving the session.